**Swapping the key for a proxy pod**

Dmitri runs his company's Kubernetes cluster, where one pod carries the traffic of Claude Code sessions. Its credential is due for renewal, and his plan was to edit the existing Secret and test right away.

The pod is Claude Code's self-hosted Agent Proxy, and replacing its Agent Proxy key in Kubernetes follows a different sequence:

1. Confirm that the cluster still meets both conditions required for a proxy pod.
2. Put the key in a new Secret.
3. Point the pod at that Secret.
4. Roll out the changed pod spec.
5. Wait for the rollout before checking the key with `claude self-hosted-agent-proxy doctor`.

Dmitri watches the downtime during the rollout. Runners host the sessions, and if the proxy stays down longer than a runner's lease, that runner can exit and interrupt its sessions.